Generating a 200k-token result in a single request exceeds the 128K-token synchronous Messages API limit of Claude Mythos 5.1. A higher ceiling of 300k output tokens exists in beta on the Message Batches API, but it is listed for nine other models: Claude Haiku 5.5, Sonnet 4.6, Sonnet 5, Sonnet 5.5, Opus 4.6, Opus 4.7, Opus 4.8, Opus 5 and Opus 5.5. Claude Mythos 5.1 is not among them. The beta header that enables the higher ceiling is `output-300k-2026-03-24`.